**Q: Since an MCP App is walled off from the host, I figured it's display-only and can't trigger tools or tell the model anything. Am I wrong?**

Yes, it can do much more than display. An MCP App, the interactive HTML interface that a Model Context Protocol (MCP) host renders in the conversation, stays isolated from the host but has a secure postMessage channel to it, and it can still call MCP tools through that channel. Over its connection to the host, the app can request tool calls, send messages, update the model's context and receive data from the host. Isolation limits direct access to the host; it doesn't stop the two from communicating.